During a cleanup, an administrator at a logistics software vendor lists old Claude workspaces to archive. One looks unused by the internal team, but a developer asks her to wait, because the shipping clients' agents may depend on it.

The developer is right to check. The vendor uses Linked billing, part of the Claude Platform OAuth beta, where each client has an OAuth access token that bills only that client. Requests made with such a token run in the workspace set as the app's default. Archiving that workspace revokes every token in it, so every client agent relying on one of those tokens would lose its credential.

Before archiving anything, the administrator compares her list with the app's default workspace. If the quiet-looking workspace is the default, it is where the clients' token requests run, and it stays off the list.